**`settingSources: []` in the Agent SDK**

An empty `settingSources` list goes further than `["user"]`. Besides skipping the working directory's settings, hooks, and `.mcp.json` servers, `settingSources: []` also skips the account's user-level hooks and MCP servers. Some inputs, such as managed policy settings, still load. In the Python SDK, where the option is `setting_sources`, an empty list takes effect only from a certain release onward, so check the installed version.